Comparing consecutive requests from a sheet-music practice app on Claude Sonnet 5.5, an engineer finds two differences. A pinned practice plan is rewritten every turn, and messages come back slightly altered after passing through the app's own data types. The code has no comments explaining either.

Both edits matter under preserved thinking, where the Claude API requires each replayed `thinking` block to match the system prompt, tool list and earlier turns that produced it. A diff shows what changed, but in a preserved-thinking migration only the owner of the harness (the request-building code) can say which edits are deliberate. The engineer lists both and asks. Round-trip drift is an accidental cause whose fix is to remove the edit. A pinned document rewritten each turn is a recurring cause, so its dropped reasoning is measured before a decision is made.